Supermetrics Marketing Analytics is a Claude marketplace plugin for analyzing and managing ad campaigns and social media. Its listing states that the plugin does not require a Supermetrics account the user already holds, in the words "No existing Supermetrics account needed." That statement appears beside the listing's description of querying data, analyzing performance and managing ad campaigns across 200+ platforms.